`VERTEX_REGION_CLAUDE_5_5_SONNET` is the region variable that Claude Code reads for `sonnet` alias requests and background requests on Google Cloud's Agent Platform. Claude Code 2.1.332 (November 25, 2026) changed those requests to read it. If only the `4_5` version of the variable is set, those requests do not use it and go to `CLOUD_ML_REGION` or `us-east5` instead.